**A test that can't run on a fresh install**

Minutes after installing Claude Desktop on a new laptop, Kofi, a desktop support engineer at a film studio, clicks **Test connection**. The test reports that it cannot run, and he starts rereading his AWS settings.

The studio uses Claude Desktop on 3P (third-party) with Amazon Bedrock and a named AWS profile, set through `inferenceBedrockProfile`. In this mode, and equally with in-app AWS sign-in through IAM Identity Center, **Test connection** sends its short test request through the app's Claude Code runtime, which the app downloads.

If that download has not finished, the test reports that it cannot run. Kofi should wait a moment and try again. He also confirms that the **Models** list holds at least one model, since the test needs one and these credential types cannot discover models automatically.